Back from two weeks away, the developer of a Claude-powered wine-pairing assistant starts a new session and cannot remember which prompt variant was ahead. The last rounds ran headless, so there is no chat to scroll through.

The Claude API eval hill-climbing loop (`/claude-api hillclimb`) keeps the state of play readable in one screen through `narrative.md`. With the full report viewer, the NARRATIVE panel renders that file. Without the full viewer, the developer opens `narrative.md` directly. Both routes show the same content, and a resumed session can read it just as a person can.

The status table at the top of the file is the per-round record, written after every round and present on disk even when the run is headless. The paragraph below it says which variant leads and why.